"Anyone under 10 employees churns inside a year" is an example of a counter-pattern, a description of what the worst customers have in common. A finding like it saves more money than any targeting criterion, according to the guide for the lead-finder skill in Anthropic's Small Business plugin. For its Ideal Customer Profile, that guide gives the worst-customer description the same weight as the best-customer one.